**A lead from `/apollo:prospect` is marked "Good" under ICP Fit. I take it that means it matched everything I asked for?**

Not quite: a full match is labelled Strong. The Apollo plugin's prospect skill scores ICP Fit, the match against your ideal customer profile, on four criteria: title, seniority, company size and industry. Strong means all four match. Good means 3 of 4 match, so your lead misses on one criterion. Partial means 2 of 4 match. A person with the right title, seniority and industry at a company outside your size range, for instance, would be rated Good.